The `name` body parameter of Update RBAC Group, a beta Claude API endpoint available only to Claude Enterprise organizations, is not uniqueness-enforced. When a group is renamed with `POST /v1/organizations/rbac_groups/{rbac_group_id}`, the new name doesn't have to differ from the names other groups already carry. Several RBAC Groups may therefore end up with an identical name, such as "Engineering".